# Decision guide: append, replace, output style, or CLAUDE.md in Claude Code

Claude Code offers several places to put your own instructions. Work through these questions in order.

**Is it a project convention that Claude should always follow?** Put it in CLAUDE.md.

**Is it a persistent persona that you want to switch to and share across a project?** Use an output style.

**Otherwise, does Claude Code's default identity still fit the task?** The answer decides between the two families of system prompt flags in the CLI.

*Yes, Claude should remain a coding assistant with extra rules.* Append. `--append-system-prompt` adds inline text to the default prompt, and `--append-system-prompt-file` adds a file's contents. This suits per-invocation instructions, output formatting, or domain context for a `-p` (print mode) script. The default tool guidance, safety instructions, and coding conventions are preserved, so you write only what differs.

```bash
claude --append-system-prompt "Always use TypeScript"
```

*No, the surface, identity, or permission model differs from Claude Code's.* Replace. `--system-prompt` substitutes inline text for the entire default prompt, and `--system-prompt-file` substitutes a file's contents. A non-coding agent in a pipeline that no human watches is the typical case. Be aware of the cost: all of the default prompt is dropped, tool guidance and safety instructions included, and you become responsible for whatever the task still needs.

```bash
claude --system-prompt-file ./prompts/review.txt
```

Whether you run interactively or non-interactively has no bearing on the choice, since these four flags work in both modes. So does the fifth system prompt flag, `--system-prompt-snapshot` (v2.1.257 or later), which sets no text and instead controls whether a conversation keeps the text it started with.